Success criteria for ticket routing with Claude are the measurable benchmarks, thresholds, and goals that a team agrees on with its support staff before deployment. They come in two groups. One group is specific to routing with a large language model (LLM): classification consistency, adaptation speed, multilingual handling, edge case handling, bias mitigation, prompt efficiency, and explainability score. The other group can be useful whether or not an LLM does the routing, and includes routing accuracy, rerouting rate, customer satisfaction (CSAT) scores, and cost per ticket.